**The prefix check on Claude Opus 5.5 and Claude Sonnet 5.5**

The preserved-thinking prefix check verifies that the conversation before a replayed `thinking` block has not been edited. Claude Opus 5.5 and Claude Sonnet 5.5 run the same check on the Claude API as Claude Fable 5.1. The outcome for an edited history depends on `prefix_mismatch_behavior`:

- `"error"`: the request fails with a 400.
- `"drop_block"`: the block is dropped as `prefix_binding_mismatch`.
- Field unset: a `thinking_mismatch_allowed` entry is reported.

This was observed on 2026-09-23 for Claude Opus 5.5 and on 2026-09-29 for Claude Sonnet 5.5.